**The `match` object of a federation rule**

`match` is a nested object in the federation rule that the Claude API's Get Federation Rule endpoint (`GET /v1/organizations/federation_rules/{federation_rule_id}`) returns. It contains four fields: `audience`, `claims`, `condition` and `subject_prefix`, where `claims` is a map of string values. The example response fills them with placeholders:

```json
"match": {
  "audience": "audience",
  "claims": {
    "foo": "string"
  },
  "condition": "condition",
  "subject_prefix": "subject_prefix"
}
```

A federation rule binds an external OIDC identity to Anthropic and evaluates its match conditions to mint an OAuth access token.